**Parsing Claude batch output and storing every message as final. A reviewer flagged `pause_turn`. What am I missing?**

A Message Batches API result with `stop_reason: "pause_turn"` holds a turn that did not complete, so it isn't a final answer. How you resume it depends on the original request:

- **Ordinary request:** submit the paused assistant content in a follow-up request, exactly as the standard `pause_turn` continuation pattern prescribes. That follow-up can be another batch request or a synchronous Messages API call.
- **Request with Resumable Messages enabled (beta):** continue the turn in a later batch, and include its resumption token together with the paused content. Do this promptly, since the token can expire soon after the batch ends.